**What a `compaction` entry measures**

A `compaction` entry in `usage.iterations` of the Claude beta Messages API reports the token usage of the compaction operation itself, which is the server-side request that summarizes the context being closed. It does not report the size of the context that was compacted away, and its counts can be much smaller than that context. For example, a compaction that closes a ~200k-token context can report only a few thousand tokens. The context window size should not be derived from a `compaction` entry, even when it is the last entry in the array.